Building and testing an Android project with Gradle is one of the things Claude can do through an MCP server from the Claude marketplace. Four tools carry the Gradle name there: `gradle-build`, `gradle-test`, `gradle-list` and `gradle-get-details`. The server that supplies this group, along with ten other tools for Android development, is Replicant MCP.